Zocks, an AI assistant for financial advisors, can be used to grow a firm organically from the book of clients it already has, its Claude Marketplace listing says. The listing offers two sample searches. One finds every client across the firm who received business sale proceeds this quarter and has had no review since. The other finds clients who mentioned a friend going through a liquidity event. Each office is then handed a list to act on.